# Threat walkthrough: what one trailing asterisk exposes on an `org:admin` rule

Consider a Workload Identity Federation (WIF) rule on Claude Platform that lets a GitHub Actions workflow obtain a token with the `org:admin` scope. Its author enters this `subject_prefix`:

```text
repo:my-org/my-repo:*
```

**How the match widens.** A `subject_prefix` must equal the subject exactly unless it ends in `*`. With the trailing wildcard, the rule accepts more than the intended workflow. It also matches `pull_request` runs, including runs triggered from forks.

**Who gains access.** Anyone who can open a pull request against `my-org/my-repo` can mint an `org:admin` token.

**What the token reaches.** The scope is the one that every WIF Admin API request requires, and it covers the entire organization. A workspace binding offers no containment, because these endpoints ignore it. The federated token acts as a service account and cannot perform every WIF operation, but it still holds a scope that Anthropic reserves for users and service accounts with the admin role.

**The correction.** Pin the subject to a protected branch:

```text
repo:my-org/my-repo:ref:refs/heads/main
```

With no trailing `*`, only that exact subject matches.

**Where the choice is made.** The rule is created on the Workload identity page of the Claude Console (`platform.claude.com/keys/workload-identity`) through **Connect workload**. The OAuth scope is set to `org:admin` under **Advanced rule options**. The wizard then creates the service account with the Admin organization role, or asks for an existing admin service account as the target. During this flow, the person creating the rule should match it to one exact workload identity and avoid broad patterns.